Thirty days of data retention apply to Claude Opus 5.6 for any organization that hasn't qualified to run it with Zero Data Retention (ZDR). Holders of a Legacy ZDR arrangement should find out whether that arrangement lets them use the model, since nothing further might be needed. Another route exists for eligible organizations: ZDR with a bucket in their own cloud account, offered in beta as Enterprise Frontier Safeguards (EFS).